**A pre-send checklist for document generation**

Before asking Claude to build a Word file through the Messages API, a developer can check three points. Does the chosen model support the code execution tool? Is that tool switched on for the request? Has the Skill for the document been listed? The first two checks exist because code execution is required for Agent Skills. They map to `model` and `tools`, and the third maps to `container.skills`, as in these Python SDK arguments to `client.messages.create`:

```python
model="claude-opus-5-6",
tools=[{"type": "code_execution_20260521", "name": "code_execution"}],
container={
    "skills": [{"type": "anthropic", "skill_id": "docx", "version": "latest"}]
},
```